**Q: We just came out of an incident. I assume the roadmap-update skill would have us shift toward reliability and ship fewer features, instead of holding to its usual split. Correct?**

Correct. The roadmap-update skill in Anthropic's Product Management plugin gives a baseline capacity split for most product teams of 70% planned features, 20% technical health and 10% unplanned work, and says to adjust those ratios to team context. For a post-incident team, the adjustment is more reliability and fewer features.

The skill names three other contexts. A new product gets more feature work and less tech debt. A mature product gets more investment in tech debt and reliability. A product in rapid growth gets more scalability and performance work.